Priya administers Microsoft Entra ID for an engineering firm that reaches Claude through Azure AI Foundry. Before rollout she wants to decide how staff prove who they are: by typing a code, through their usual browser, or through the operating system's own account handling.

Claude Desktop on 3P, the third-party deployment of Claude Desktop that is controlled by managed-configuration keys, has a key for this choice. `inferenceFoundryAuthFlow`, shown in the app as "Entra ID sign-in flow", controls how Entra ID sign-in runs for the Foundry provider. It is an enum, available since version 1.19367.0, with three values:

- `device-code`, the default
- `browser`, which uses the system browser
- `broker`, which uses the OS identity broker

If Priya leaves the key unset, her staff get device-code sign-in. She can set another value in an MDM profile or the local configuration file, or return it from a bootstrap server.